**Q: We run two Linked billing apps. Can they share one service account, and where do I attach it?**

They can't share an operator. In the Linked billing beta on the Claude API, every OAuth app needs its own operator service account, the non-human account that bills that app's linked customers. Pick one that isn't already the operator of another app. Create the service account together with its federation rule first. Then open the app in the Claude Console, go to the **Client authentication** tab, choose the account under **Operator service account**, and click **Save**. You need the Admin role in your Claude organization for this. For your two apps, that means two service accounts, each selected on its own app's tab.